**No unsuffixed scope for Zoom Rooms in Zoom Phone**

Some Zoom Phone endpoints accept a plain granular OAuth scope with no suffix, such as `phone:read:voicemail`. A developer managing rooms, room phone numbers or room calling plans will not find such an option in the Zoom plugin's granular scopes reference, which is kept in Anthropic's knowledge-work-plugins repository. There, each choice ends in `:admin` or `:master`, as with `phone:read:room:admin` and `phone:read:room:master`. This holds for all of the Zoom Phone endpoints grouped under Zoom Rooms.